Two engineers at a genomics analysis startup are reviewing a pull request for the process that runs agent work on their own compute cluster. One imported a class directly, the other obtained an object from the API client, and they are arguing over which version is the real worker.

Both are. For self-hosted environments in Claude Managed Agents (beta), the worker class is `EnvironmentWorker`. The call `client.beta.environments.work.worker(...)` is a factory, meaning a method that builds the object for the caller, and it returns that same class. Python code can instead import the class from `anthropic.lib.environments`, and TypeScript code from `@anthropic-ai/sdk/helpers/beta/environments`.

The factory sits under `client.beta.environments.work` in the Python and TypeScript SDKs, next to the client methods `poller`, `stats` and `stop`. Code that already holds a client can reach the worker from that one namespace.